**When many new blocks pile up between two Claude requests**

An agent conversation on the Claude Messages API can gain a lot of content between one cached request and the next. Once the breakpoint has advanced by 20 blocks or more from the place where the cache was last written, that earlier entry is out of reach. Using more than one `cache_control` breakpoint, out of the 4 a prompt allows, is the remedy. The range that the old entry fell outside is called the lookback window.